An AI security server, the HTTPS service that allows or denies a Claude Enterprise organization's governed requests, can be unreachable, answer with an error, or run past the verdict timeout. The request it was meant to judge then either goes ahead uninspected or gets blocked. Which of the two occurs depends on the organization's choice for the failure handling setting of Inference hooks.